A 400 response to a request that adds or removes one of Claude's tools mid-conversation (beta) may mean the block points at something `tools` never declared. For example, with only `get_weather` in the `tools` array, the block below fails. A `tool_addition` or `tool_removal` block selects a declared tool through `{"type": "tool_reference", "name": "..."}` in its `tool` field, and that name must exist in `tools`. Error handling on the Claude API can recognize the case by reading `error.details.error_code`, whose value is `tool_reference_unresolved`.

```json
{
  "type": "tool_addition",
  "tool": {"type": "tool_reference", "name": "db_query"}
}
```